A translation service shows customers a running token and cost figure for each job. Its backend fetches the agent's session again and again in a loop to refresh that figure.

Claude Managed Agents (beta) makes the loop unnecessary. The `session.usage` event delivers the same cumulative snapshot that a fetch of the session would show, and it appears in two places: on the session stream and in the event history. The backend can watch the stream for `session.usage` and update the figure when one arrives, or read it from the history later.

The snapshot contains the `usage` object, which holds token counts, server tool use, active time and list cost. If the session has a budget, meaning a spend cap, the snapshot includes `budget` as well. In the C# and Go SDKs, these are spelled `Usage` and `Budget`.